**Picking a request style for an agent whose async jobs are slow**

One agent's async calls usually end quickly, while another's, such as video renders, usually run far beyond five minutes. On the Claude Messages API, the second agent would see a 404 and a forced replay for most late results (outcomes sent once a call ends) if its conversation lived in a short-lived message thread. What matters is the share of calls that would outlast the thread. When that share is the majority, skip the beta feature (`message-threads-2026-08-12`) and send requests without the `thread` field.